**Limiting which files Claude can upload to web pages**

Filling a web page's upload field with a local file became something Claude could do on December 17, 2026, when Claude Desktop v19.39161.1 extended the Code tab's built-in browser for third-party deployments. The capability applied only with `builtinBrowserEnabled` turned on. It carried a warning for administrators: Auto mode let most uploads pass with no question, and a file did not have to sit inside the session's folder to be sent. The setting named for restricting the eligible files was `allowedWorkspaceFolders`.